If every Claude API request your organization sends is for your own company, you have no customer traffic for Anthropic to separate. The deciding factor is who the requests are for: your company itself, or customers who use Claude through your product or platform (end customers). In the first case, where your company is the only one using Claude, you can skip user profiles.